Farah Rahman maintains a billing service and left Claude following up on her pull request after running `/ship` in Claude Code. Returning from lunch, she found `Not run · permission denied` in the session and suspected a broken install.

Nothing is broken. Claude's ongoing work on a pull request, started after `/ship`'s review or by `/steward`, is called a watch, and a watch runs under limits. `Not run · permission denied`, like `Claude Code did not run this`, means that Claude tried a step and something refused it: a limit on the watch, or one of Farah's own rules or hooks. When Claude's messages mention "the fence", they mean those limits.

The same message appears when the watch had already ended. To tell the cases apart, Farah can type `/tasks` in a terminal session while Claude is idle and see whether a watch is still running.